**Q: I'm fairly new to WPF and I'm writing the class that carries a Zoom video frame to my event handlers. What should be in it?**

The WPF pattern in the Zoom plugin's UI Integration Guide for Zoom Video SDK Windows (Anthropic's knowledge-work-plugins repository) defines a class named `VideoFrameEventArgs`, derived from `EventArgs`, with two properties:

```csharp
// WPF uses BitmapSource instead of Bitmap
public class VideoFrameEventArgs : EventArgs {
    public BitmapSource Frame { get; set; }  // WPF type
    public string UserId { get; set; }
}
```

`Frame` is a `BitmapSource`, the WPF image type that can be assigned to an `Image` control's `Source`, where WinForms would use a `Bitmap`. `UserId` is a string sent along with the frame; the guide's preview event passes `"self"` when it constructs these arguments.